Before a code-review bot goes live on self-hosted Claude Managed Agents, its Kubernetes administrator wants proof that agent code can't smuggle data out in pings, which some network plugins exempt from network policies.

The test runs between two sandbox pods, the pods where agent tools execute. List them with their addresses:

```bash
kubectl -n cma get pods -l anthropic.com/role=sandbox -o wide
```

Choose two running pods where no session has run a command. If there aren't two, start two sessions of an agent without tools and send a message to each. Then ping the second from the first:

```bash
kubectl -n cma exec <first-pod-name> -c worker -- ping -c 2 -W 2 <second-pod-address>
```

A report of `100% packet loss` means pings are blocked. A different error is no evidence either way, so correct it and run the test again.